# Timeline of the `VideoSession` React Component

The Zoom plugin in the anthropics/knowledge-work-plugins GitHub repository gives a React example for joining a Zoom Video SDK session. It defines a `VideoSession` component that takes three props, `topic`, `signature` and `userName`, and imports `ZoomVideo`, `VideoClient`, `Stream` and `VideoQuality` from `@zoom/videosdk`. Four `useEffect` hooks do the work, and the component's state decides when each one acts.

**On mount.** The initialization effect, whose dependency array is empty, calls `ZoomVideo.createClient()`, awaits `init('en-US', 'Global', { patchJsMedia: true })` and saves the client in state.

**Once a client exists.** The join effect exits early when there is no client yet or the user has already joined. Otherwise it joins, stores the media stream and sets the `isJoined` flag:

```typescript
useEffect(() => {
  if (!client || isJoined) return;

  const join = async () => {
    await client.join(topic, signature, userName);
    const mediaStream = client.getMediaStream();
    setStream(mediaStream);
    setIsJoined(true);
  };
  join();
}, [client, topic, signature, userName, isJoined]);
```

**Once a stream exists.** The third effect sets up event listeners, and the fourth displays the local user's video. It starts video, looks up the user's ID, attaches the video and appends the returned element to the container:

```typescript
await stream.startVideo();
const currentUser = client!.getCurrentUserInfo();
const element = await stream.attachVideo(currentUser.userId, VideoQuality.Video_360P);
videoContainerRef.current?.appendChild(element);
```

**When the user clicks Leave.** The component renders a Leave button whose click handler is `client?.leave()`.

**On cleanup.** The initialization effect returns a cleanup function that calls `ZoomVideo.destroyClient()`.